While copying a memory tool's settings to make a second entry, Rafael, a freelance developer, notices that the tool's identifier appears twice in the original. He wonders whether both are needed and whether they may differ.

In the Anthropic Terraform provider's `anthropic_beta_bedrock_agent` resource, a Managed Agents agent on Amazon Bedrock, entries in `tools.memory_toolset_20261030.configs` have a required `name` and an optional `type` string. He may omit `type`. If he sets it, it must equal that entry's `name`. It takes the same seven values: "memory_list", "memory_read", "memory_search", "memory_write", "memory_str_replace", "memory_append" and "memory_delete".

```terraform
tools = [{
  memory_toolset_20261030 = {
    configs = [
      { name = "memory_read", type = "memory_read", enabled = true },
      { name = "memory_str_replace", enabled = false }
    ]
  }
}]
```

Both entries follow the rule, one with a matching `type` and one without any. When Rafael changes `name` in a copied entry, he has to update or delete `type` as well.